The output template of `/vendor-ai-review` (ai-governance-legal plugin, anthropics/claude-for-legal) begins with a work-product header that differs by the user's role, followed by a warning. The warning says that the review derives from vendor contract terms that are typically confidential under NDA, that it may itself be privileged, and that it inherits the confidentiality and privilege status of those terms. Distributing it beyond the privilege circle, for example by forwarding it to the vendor or sharing it in an open channel, can waive privilege and breach the NDA.